# Troubleshooting: `claude -p` finished, but background work is missing

**Symptom:** a non-interactive Claude Code run (`claude -p`) ended, and the answer lacks the outcome of something Claude was running in the background.

**A background subagent hit the cap.** The run stays open for background subagents and workflows only until each finishes or the 10-minute cap on waiting ends the wait, and it can still exit with code 0. Look in stderr for a line starting with `Background tasks still running`. It confirms that Claude Code reached the cap and stopped the work named in the line. Raise the cap, here to 30 minutes:

```bash
CLAUDE_CODE_PRINT_BG_WAIT_CEILING_MS=1800000 claude -p "<prompt>"
```

**A subagent's long command moved to the background.** This happens when the command reaches its timeout, and the run can then exit with code 0 before the command is done. Set the default timeout higher than the command's run time, here to five minutes:

```bash
BASH_DEFAULT_TIMEOUT_MS=300000 claude -p "<prompt>"
```

If the command belongs to a background subagent and takes over 10 minutes, raise the 10-minute cap as well.

**The budget ran out.** A run that reaches its `--max-budget-usd` cap stops the remaining background work and does not wait for it.

**The work was an MCP call or task.** `claude -p` doesn't wait for background MCP (Model Context Protocol) work. For an MCP task on a remote server, the job goes on, and you can follow it again by resuming that session, though not as a one-shot `claude -p "<prompt>"` run. For an MCP call that automatic backgrounding moved, the result is lost.